**Q: I run quality control in a chemistry lab, and I'm curious whether Claude Science has been compared against a lab's own numbers. How close did it get, and how long did it take?**

Anthropic described one such comparison on December 15, 2026. Claude Science processed and interpreted the raw data files from a routine quality-control sample in under 25 minutes. According to Anthropic, the results matched the lab's own processing of that sample: Claude Science measured purity at 96.4%, and the lab's figure was 96.33%. The example concerns a single routine sample, which Anthropic cited alongside uses in astrophysics and physics.